# How to turn a Shopify product into a social post with social-content-engine

These four steps come from the social-content-engine skill in Anthropic's small-business plugin (GitHub repository anthropics/knowledge-work-plugins). They describe what the skill tells Claude to do when Shopify is connected and the design is built in Canva.

**1. Choose a product worth posting.** Check `variants[].inventory_quantity` first. Out-of-stock items are skipped, and so are items with inventory too thin to survive the post working. The skill gives the reason in one line: "A sold-out product featured on a Tuesday is a customer complaint on Wednesday."

**2. Move the image into Canva.** Upload from the Shopify image URL, poll the upload job until it succeeds, and record the asset ID that comes back. An autofill image field accepts that ID and no other value.

**3. Write the benefit line.** The material is `body_html`, the Shopify field holding the product description. Its tags are stripped, and raw HTML is never pasted. The skill's instruction is to write the line "from the description, not with it", since descriptions are written for a product page and not for a feed. Claude pulls out the one concrete thing and drops the rest.

**4. Carry the price through unchanged.** Claude states only a price that the Shopify connector actually returned and copies the number from the API response. Rounding it, converting it and inferring a sale price are all ruled out. The skill regards a wrong price in a public post as the most expensive error it can make, because the owner cannot quietly fix it after a hundred people have seen it.